pdf-viewer is a plugin listed in the Claude plugin marketplace on claude.com. Its listing describes it as a way to "Read, annotate, and interact with PDF files," and it does this through an interactive viewer. The viewer's capabilities, as the listing gives them, are search, navigation, annotations, form filling and text extraction. The listing page also carries an "Add to Claude" link.